Whether identity-provider settings in Claude Desktop on 3P wait for the user's approval depends on how they were delivered. Settings from an MDM profile, the Enterprise Admin Console, or the local configuration file take effect without approval. Settings returned by a bootstrap server stay inactive until the user approves them, unless machine-scoped device management supplied that server's address. An administrator who wants different behavior uses `trustBootstrapDelivery`, which overrides the default. This rule is what the "Consent required" label means, and it applies to `inferenceIdpOidc`, the OpenID Connect identity provider object available since version 2.7032.0.